A developer at a bicycle shop built an assistant that recommends a frame style from a customer's description of their riding. His first prompt simply listed road, gravel, mountain, touring and commuter frames and asked Claude to pick one, which left Claude a lot of analysis to do without proper guidance. He then pasted in detailed criteria for all five styles and ended up with an enormous prompt.

A simple prompt gives too little guidance, while an enormous one can confuse Claude because it has to juggle multiple complex analyses simultaneously. A parallelization workflow addresses both problems. The developer writes one specialized request per frame style, each carrying only that style's criteria, runs the requests at the same time, and then makes a final request that combines the results into a recommendation.